A freelance DevOps consultant is setting up a client's reporting job. The job's service account belongs to the organization's default workspace only implicitly: nobody ever added it there by hand. She wants to give it the `workspace_developer` role in that workspace and reaches for the role-changing endpoint.

That endpoint is the wrong tool for this case. The Claude API's Update Service Account Workspace Member endpoint, in the beta organization API, can update only explicit workspace memberships. The implicit default-workspace membership is outside its reach. To set a role on that membership, she adds the service account to the workspace explicitly with a different call:

```
POST /workspaces/{workspace_id}/service_accounts
```

The update call, `POST /v1/organizations/workspaces/{workspace_id}/service_accounts/{service_account_id}`, remains the right one for her client's other workspaces, where the service account was added explicitly.